**A stargazing planner that keeps talking while it condenses**

An app for amateur astronomers plans observing nights over long chats and sends Claude's thinking blocks, the reasoning content in its replies, back with each request. The developer condenses old messages without pausing the user and wonders what happens to reasoning from exchanges that occur in the meantime.

With background compaction on the Messages API (beta, select models, header `compact-2026-09-04`), the summary is written by a separate request. Turns that arrive before it finishes are kept turns: they stay in the history after the compaction block. On a model with preserved thinking, their thinking is not valid unconditionally. It holds only while the conditions for kept thinking hold. Timing matters as well. Once the block arrives, swap it in and send the swapped history on the very next request, so that thinking produced while the summary was being written stays valid.